Linear, Asana, monday.com, ClickUp and Atlassian are the five project tracker tools included as MCP connections in Anthropic's product-management plugin. These connections link the plugin to the external tracker as a data source. The plugin's README gives them three uses: roadmap integration, ticket context, and status tracking. Of the plugin's seven connection categories, project tracker has the longest list of included tools.